If people on a Team plan tag Claude in a Slack channel and get no answer, one cause to check is funding. On that plan, Claude Tag stays unable to answer in channels for as long as the organization has not funded its usage balance. Putting funds on the usage balance is the prerequisite that removes this particular block.